**Q: How do I switch effort mid-conversation on Claude Sonnet 5.5 without losing my prompt cache?**

Use a per-message effort change. This feature, which is in beta, sets a new effort level partway through a conversation and keeps the prompt cache. Editing the top-level `effort` value between requests does the opposite: it invalidates the cache.

Check your thinking setting first, because per-message effort changes need adaptive thinking. If your requests send `thinking: {"type": "between_tools"}`, the setting that runs Claude Sonnet 5.5 without up-front thinking, a per-message `output_config.effort` that differs from the level in effect returns a 400 error. Move to adaptive thinking if you want the level to vary from turn to turn.